**Q: Quick check of my routes for a Claude Enterprise MCP tunnel (Helm): `team_wiki: http://wiki.example.corp` and `crm: http://10.0.3.4:8080/api`. Valid?**

Neither one is. A route name may contain only lowercase letters, digits, and hyphens, so the underscore in `team_wiki` has to go. The internal URL takes the form `scheme://host:port` with no path, so the first URL lacks a port and the second must lose `/api`. Assuming the wiki server listens on port 8080, the corrected values are:

```yaml
gateway:
  config:
    routes:
      team-wiki: http://wiki.example.corp:8080
      crm: http://10.0.3.4:8080
```

The tunnel stack needs at least one entry under `gateway.config.routes`. If you switch a route to `https://`, also set `include_system_cas` or a mounted `ca_file` in the proxy settings.